**Q: My wallet holds ETH on Ethereum and on Arbitrum. The TRES validation skill adds those up and compares one ETH total with DeBank, correct?**

A: Not by default. The `tres-asset-balance-validation` skill in the TRES Finance plugin for Claude Code matches native tokens such as ETH and BNB per chain first, mapping DeBank's `chain` field to TRES platforms. Your wallet should produce two comparison rows, one matched to DeBank's `chain: "eth"` entry and one to `chain: "arb"`. Aggregating across chains is only a fallback, used when DeBank returns fewer entries than TRES for the same symbol, and it adds a note like `"Aggregated: ETH (eth) + ETH (arb)"`. The skill's reason is that summing first can mask a perfect match on one chain and yield a single misleading delta.